**Can Claude Desktop on 3P run a task without stopping for permission at every step?**

Our analysts are tired of clicking approve. Is there a hands-off setting?

**Answer:** Yes. In Claude Desktop on 3P 20.3155.0 or later, administrators can let users run tasks in the **Skip all approvals** permission mode, which is also called bypass permissions mode. In that mode Claude uses connectors, edits files, runs shell commands, and opens web pages in a task without asking the user, apart from a few actions that still prompt, such as deleting files in a folder. Weigh the risk first: no safety classifier reviews what Claude does in this mode, so it can put your organization's data at risk. The mode stays off until an administrator sets the managed-configuration key `skipApprovalsEnabled` to `true`.